**Q: I thought zero data retention and HIPAA eligibility came as a pair on Claude Platform. Does the web fetch tool break that pattern?**

They are two separate statuses, and for the web fetch tool they differ. Web fetch, the `web_fetch` tool that lets Claude retrieve the full content of webpages and PDF documents, has a HIPAA status of "Not eligible". Its zero data retention (ZDR) status is "Eligible", with restrictions that apply to Covered Models.

The ZDR status tells you nothing about HIPAA, so a workload that requires HIPAA eligibility cannot rely on `web_fetch`. The ZDR side has its own condition as well: `web_fetch_20260209` and later versions are not eligible for Legacy ZDR or EFS ZDR by default, because they use dynamic filtering, in which Claude runs code to filter fetched content.